Months of prototypes have left a platform administrator with a workspace full of finished runs, unused setups and abandoned agents. He wants them to stop using up quota, but he would still like to look them up later.

The archive verb in Claude Managed Agents fits that goal. Archiving keeps the record for audit and retrieval, tears down any live container, and stops the resource counting against workspace quotas. Sessions (runs of an agent), environments (the configuration a session runs in) and agents each have their own call in the Python SDK:

```python
from anthropic import Anthropic

client = Anthropic()

client.beta.sessions.archive(session.id)
client.beta.environments.archive(env.id)
client.beta.agents.archive(agent.id)
```

Each call takes the resource's ID. Delete, which only some resources offer, removes the record entirely. Archive is the right choice for most workflows, and delete is for cases where the record specifically needs to be gone, such as test cleanup.